Spoken requests can be carried out by Claude before anyone has clicked "Send." On Enterprise plans, and in some organizations, this is narrowed: a request that Claude hears while the user is working in another app is held until "Send" is clicked. This behavior belongs to voice calls in Claude Duet for Mac, the feature opened with "Talk with Claude."